`/commercial-legal:customize`, a skill in Anthropic's claude-for-legal repository, begins by having Claude read two files: the commercial-legal plugin's own config and the company profile one level up.

```
~/.claude/plugins/config/claude-for-legal/commercial-legal/CLAUDE.md
~/.claude/plugins/config/claude-for-legal/company-profile.md
```

If the plugin config is missing, or if it still holds `[PLACEHOLDER]` values, Claude is instructed to tell the user that setup has not been run and to direct them to `/commercial-legal:cold-start-interview` first. The reason given is that customize adjusts a profile the user already has.